The "why:" line printed by `drop_block_probe.py`, the Claude API's preserved-thinking replay script, relays hints from the unpublished `anthropic-thinking-prefix-mismatch` response header. In `--stream` mode the header can be missed, and the line may then not appear. A missing line or missing header means only that no diagnosis was received. The conversation may still have a break, that is, a thinking block invalidated by an edit to earlier history, so check the request diff and `input_transformations` (beta header `thinking-binding-controls-2026-08-01`).